**Reducing client-side polling in MCP**

Having a client poll repeatedly to learn whether asynchronous work has finished is expensive. The Model Context Protocol (MCP) maintainers want extensions through which the server announces completion itself, so polling is no longer the only option. The intended mechanisms are push delivery through channels and subscriptions, with webhooks among them. The Tasks & Events Working Group owns this effort, which the roadmap of 2026-11-16 names server-initiated events. It is a plan for the roadmap period and not a firm commitment.